Consider two admin sources for Claude Code, with the managed setting `managedSourcesBehavior` at `"merge"` so that they are combined (v2.1.242 or later). The higher one defines `availableModels` and no overrides, and the lower one defines model overrides. The result is that no source's overrides apply. Had no higher source set `availableModels` on its own like that, the value from the highest source defining overrides would be used. The key subject to this pairing is `modelOverrides`.